A university lecturer preparing a software engineering seminar wants to discuss whether code could be checked against laws and regulations all the time, instead of at occasional reviews. He is looking for a published description his students can debate.

Anthropic's guide "Scaling agentic coding across your organization," which reflects insights as of August 2025, provides one. It describes regulatory compliance agents as agents that understand specific regulatory requirements and names GDPR, SOX, and HIPAA as those requirements. In the guide's description, the agents continuously audit codebases for compliance issues and automatically implement required controls and documentation.

The lecturer can split that into three parts for discussion: understanding a specific regulation, auditing the code on an ongoing basis, and making the required changes along with the documentation. The guide offers this as one example of the specialized agents teams build on agentic coding platforms like the Claude Code SDK.